# Agent Skills for financial documents on the Claude API

Claude's Excel, PowerPoint and PDF skills let a program ask Claude for finished documents in those formats. The Claude Cookbook notebook "Claude Skills for financial applications", published on October 15, 2025, puts these three skills to work on finance tasks: it builds financial dashboards, portfolio analytics and automated reporting workflows with the Anthropic Python SDK.

These API skills are not a separate implementation. According to the notebook, they are the same Skills that power Claude Creates Files, the capability that lets Claude create professional financial documents directly in the interface. A developer who calls them from Python is therefore using what Claude itself uses when it makes such files for a person.

Four kinds of work are covered:

- **Excel financial models** that contain formulas and charts.
- **Executive presentations** generated from financial data.
- **Portfolio analysis tools** that include risk metrics.
- **Multi-format reporting pipelines** that run automatically.

A request states which skills it wants through the `container` parameter of the Messages API, called in the notebook through the beta method `client.beta.messages.create`. The parameter holds a `skills` list, and each entry in the list is a dict with three keys: `type`, `skill_id` and `version`. The entry for Excel looks like this:

```python
container = {
    "skills": [
        {"type": "anthropic", "skill_id": "xlsx", "version": "latest"}
    ]
}
```

Here `xlsx` identifies the Excel skill, `anthropic` is its type, and `latest` is the version requested. Because the value of `skills` is a list, the notebook's helper function accepts the list as an argument and passes it along as `container={"skills": skills}`, so one function can serve prompts that need different skills.